**Q: We've been using the Anthropic Terraform provider to inspect our Claude Managed Agents, and I noticed that an MCP toolset has a `configs` list as well as its defaults. What is in each item of that list?**

Each item of `tools.mcp_toolset.configs` in the `anthropic_beta_agent` data source has three attributes, all read-only:

- `name` (String)
- `enabled` (Boolean)
- `permission_policy` (nested attributes), the permission policy for tool execution

Compared with `tools.mcp_toolset.default_config`, the resolved default configuration for all tools from an MCP server, a `configs` item has the same `enabled` and `permission_policy` pair and adds `name`. The types also differ: `configs` is an attributes list, while `default_config` is one nested object.